The Meeting SDK Windows runbook in the Zoom plugin, a partner-built Claude plugin, carries a warning about names: "SDK/API names can drift by version; validate current names against docs/raw-docs before release." It lists where to check. One of the official documentation links is https://developers.zoom.us/docs/meeting-sdk/windows/, and one of the raw docs locations it gives in the repo is `raw-docs/developers.zoom.us/docs/meeting-sdk/windows/`.